An Enterprise organization may want no desktop extensions running for its members at all, including ones it previously approved on its allowlist. One setting does this for accounts in the organization: once Claude Desktop next receives it, extensions that are installed stop working and the directory of extensions disappears from view. Desktop extensions here means local MCP servers packaged as `.mcpb` files. The setting is **Block all desktop extensions**, which is in beta, limited to Enterprise plans, and dependent on Claude Desktop 4.29.0 or later.